An events coordinator at a trade association streams a monthly online seminar inside the members' website. Her contractor reports that some attendees are stopped at the door and that the presenter once couldn't start the session.

These are registration and login errors, as listed in the Zoom Meeting SDK for Web error-code reference in the Zoom plugin, a Claude plugin from Anthropic's knowledge-work-plugins repository. Each code names what is missing.

Code `3000` EMAIL_REQUIRED means a webinar needs an email, so the contractor provides `userEmail` in the join params. Code `3099` REGISTRATION_REQUIRED means the meeting requires registration, and the fix is to get the `tk` token from the registration API. Code `3100` LOGIN_REQUIRED means a Zoom login is required, so the app provides a ZAK token for an authenticated join. Code `3624` HOST_EMAIL_REQUIRED means the webinar needs the host or alternative host, so host credentials must be used to start it.